**Gaps in exported spans while a destination is off**

Spans that Claude API workspaces produce while a telemetry destination is switched off never reach that destination: the API sends it nothing in that period and doesn't deliver those spans afterward. A telemetry destination is an organization's registered OpenTelemetry endpoint, and it gets the spans of its covered workspaces only while switched on. Which condition applies is visible on the `TelemetryDestination` object in `state`, whose `type` reads `disabled` or `enabled`.